Two settings in Claude Code seem, at first glance, to serve the same goal, which is to "make the answer better." A user can change the model setting, or change the effort level, and it is not obvious how the two differ. An explanation of both appeared on claude.com on July 7, 2026, written by Lydia Hallie under the title "Choosing a Claude model and effort level in Claude Code."